OpusClip's ROI calculator is a spreadsheet for live sales calls that Claude Code produced within 60 minutes, after weeks of failed internal attempts. According to Anthropic's case study, Franz-Josef Schrepf, Head of Enterprise Revenue and Partnerships, fed transcripts from internal meetings to Claude Code and asked it to design the calculator. The sales team uses it daily, and it unblocked five enterprise deals in the first month.